**Code style in the Anthropic SDK for Rust**

The Anthropic SDK for Rust is the `anthropic` crate, developed in the GitHub repository anthropics/anthropic-sdk-rust. Its contributor file, CLAUDE.md, records style rules that human and AI contributors follow.

*Lints.* Library code may not use `unsafe`, and the `clippy::pedantic` lints are switched on. Exceptions that apply to the whole crate are collected in `src/lib.rs`, and each one carries its reason. Any further `allow` is attached to the single item that needs it.

*Layout.* A module that has child modules lives in `foo/mod.rs`. It is not written as `foo.rs` next to a `foo/` folder. Each crate is imported with one `use` statement, and this holds for examples as well. The script `./scripts/format` combines imports in code, whereas a plain `cargo fmt` does not. rustfmt leaves the contents of `json!` untouched, so the contributor lays them out like JSON:

```rust
json!({ "a": 1 })
```

The value stays on one line if it fits. Otherwise it takes one key per line.

*Documentation.* Every public item has a doc comment whose first line makes sense alone, because an editor's hover shows that line first. A `# Errors` section names what can go wrong. Links to other items are written `` [`Type`] ``, which lets rustdoc check them.

*Smaller habits.* Examples propagate failures with `?` and avoid `unwrap`. A value drawn from a known set is modelled as an enum, not as a string that code compares. A message is written at the place where it is printed or returned, not stored in a `const`.